A graduate student links her Outlook.com account to Claude, then asks it to find a time when her study partners are free and to search a team site. Neither request works.

These are limits of a personal Microsoft account in Claude's Microsoft 365 connector, the option offered on Free, Pro, Max and Ultra plans. A personal account doesn't include SharePoint, Teams, meeting summaries, inbox rules, automatic replies, shared mailboxes or calendars, or finding times when other people are free. Claude also doesn't search shared drives or team sites. It searches her own OneDrive, including shared items she has added to it.

For a folder that a friend shared, adding it to her own OneDrive makes it searchable. SharePoint and Teams need a work or school account, which requires admin setup. Only one Microsoft account connects at a time, so switching means disconnecting and connecting again.